Streaming, cache friendliness, client-run agentic loops over server tools, client-exposed tools that servers can call, and an easier route to structured outputs were all named as possible next steps for sampling in the Model Context Protocol (MCP), where a server asks the client for model output. None of them was part of the accepted design, although the design was written so that each could be built on top of it later. The proposal that listed them is SEP-1577, Sampling With Tools (Standards Track, created 2025-09-30, now Final), and the current MCP specification holds the authoritative requirements.